**I do UX reviews for a mixed reality app, not engineering. My understanding is that the Meta VR plugin for Claude has a design-focused skill too. Am I remembering that correctly?**

Yes, you are thinking of `hz-immersive-designer`, one of the skills in the Meta VR plugin in the Claude marketplace. It guides the design of comfortable, intuitive VR/MR (virtual and mixed reality) experiences for Meta VR and Horizon OS. The plugin's listing gives its topics as comfort guidelines, interaction patterns, spatial layout and accessibility. UX design review is one of the uses that the listing states for the skill, so it fits the reviews you run.